Citations on the Claude API, which link Claude's claims to supporting passages, operate in three stages. First, you provide documents and enable citations on them; PDFs, plain text documents and custom content documents are the supported formats. Second, the API processes the documents by chunking them, meaning it sets the units that can be cited. Third, Claude responds, and its claims come with citations.